Knowledge search in the Candid connector opens Candid's expert knowledge base to Claude. That knowledge base holds research reports, training materials, blog posts, and curated daily news. It suits a question such as "What are the latest trends in climate philanthropy?", for which Claude searches recent articles and research and synthesizes the findings. It also suits a beginner who asks about grant writing best practices. The connector is in beta and available on paid Claude plans.